**Q: What do skills in Claude actually do? I keep seeing the word.**

Skills are one of Claude's personalization features, and they add specific behaviors or capabilities to your conversations. A skill can customize how Claude communicates, apply specialized expertise, or define a repeatable behavior that you activate on demand. If you want Claude to handle a certain kind of request the same way each time you call for it, that last use is the relevant one. Claude's other two personalization features are defined by scope: Instructions for Claude apply across your whole account, and project instructions apply to the chats in one project.